**OpenAI Ads by Markifact: one connector and two skills, correct?**

Correct. The Claude marketplace listing for OpenAI Ads by Markifact, a plugin for working with ads in ChatGPT from within Claude, shows three included items. The connector is named Markifact, and it connects to `api.markifact.com`. The two skills are `getting-started` and `openai-ads`.

The skills divide the work between them. `getting-started` covers onboarding and guidance on the plugin's workflow, while `openai-ads` is for working with OpenAI Ads through Markifact, including reports, account audits and changes to campaigns.